The `TASKS.md` template in the task-management skill of Anthropic's productivity plugin consists of a `# Tasks` heading and four second-level headings. When Claude creates a new file, the skill says to use this exact template, without example tasks:

```markdown
# Tasks

## Active

## Waiting On

## Someday

## Done
```

In order, the four parts are Active, Waiting On, Someday and Done.